`parsed_output` holds the structured result on the final message of a `client.messages.stream()` call in the `anthropic` Python SDK 1.x. The stream is opened with a type such as the Pydantic class `Order` as `output_format`, and `get_final_message()` returns the message. When `stop_reason` is anything other than `"end_turn"`, there is no structured output, so the code raises an error before touching the attribute.

```python
with client.messages.stream(..., output_format=Order) as stream:
    message = stream.get_final_message()
if message.stop_reason != "end_turn":
    raise RuntimeError(f"No structured output: {message.stop_reason}")
order = message.parsed_output
```